# Briefing: the Account Overview in Common Room's account-research skill

For a request like "Tell me about Datadog," the account-research skill of the Common Room plugin has Claude produce an Account Overview with up to eight sections:

```
## [Company Name] — Account Overview

**Snapshot**
**Key Details**
**CRM & Ownership** [If CRM fields returned]
**Scores** [If scores returned]
**Signal Highlights** [If activity/signals exist]
**Top Contacts** [If contacts returned]
**RoomieAI Research** [If `researchResults` returned]
**Recommended Next Steps**
```

Several sections carry limits. Snapshot runs 2–3 sentences. Scores appear as raw values or percentiles. Signal Highlights lists the 3–5 most important signals with dates. Top Contacts shows the top 5 and flags new arrivals and anyone who left. RoomieAI Research summarizes the research answers in `researchResults`. Recommended Next Steps gives 2–3 specific, signal-backed actions.

A tool call must stand behind each fact in the briefing. Sections without returned data are dropped. When data is sparse or missing, Claude is told not to fill the template at all: it shows what came back, lists what's missing (or writes "Not in your workspace"), and places web findings and fields from Prospector, Common Room's lookup for companies outside the workspace, under their own labels.

Judgments need the same grounding. Asked whether an account is a good fit, Claude compares its size, industry, tech stack and hiring with the ICP, meaning who the user's company sells to, taken from the company context. It notes timing signals such as funding, trial status or an activity spike, and states which returned values support each conclusion.